`Upload::from_path` in the Anthropic Rust SDK builds an `anthropic::Upload`, the value that the Files API accepts for uploading, from a file on disk. The function is async, so it is awaited before anything else is chained on. The `content_type()` call then sets the file's MIME type on the resulting value.

```rust
use anthropic::Upload;

let upload = Upload::from_path("report.pdf").await?.content_type("application/pdf");
```